A customer support director keeps switching between her Zoom conversations and the other data sources her team has connected, running the same search in each to piece together the history of one account. She would like a single spot to look.

Zoom Agentic Search, an AI enterprise search product powered by Claude, offers that. Its Claude Marketplace listing calls the feature "Search across sources" and describes it as searching Zoom conversations and connected data sources in one place. The director asks her question about the account once, within Claude, and the product uses both the Zoom side and the connected sources as context, returning a synthesized answer instead of leaving her to repeat the search tool by tool.